**Removing a profile after an account closes**

An end customer closing their account is one occasion on which a platform may want to remove the user profile that it registered for that customer. The beta User Profiles API on platform.claude.com provides an operation for this, in which the platform places the profile's ID where `{user_profile_id}` appears and sends the request below. The operation is named Delete User Profile.

```
DELETE /v1/user_profiles/{user_profile_id}
```